**Starting from a topic or time range in Zoom**

When a user remembers what a Zoom meeting covered, or roughly when it took place, the zoom-mcp skill sends the request down its semantic search and meeting assets path on the Zoom MCP server. Getting useful recap data this way depends on AI Companion features such as Smart Recording and Meeting Summary being turned on. Access depends on holding both `meeting:read:search` and `meeting:read:assets`. The skill ships in the partner-built Zoom plugin within Anthropic's knowledge-work-plugins repository.